Protein engineer Sofia has a batch of computer-designed molecules meant to stick to a target. She wants a second check on the designs and an honest record of what remains untested.

Binder Gauntlet, a skill in the Life Sciences Marketplace for Claude Code (anthropics/life-sciences), does three things for de novo designed protein binders, meaning binders designed from scratch. It validates them with independent re-prediction and controls, it profiles their developability, and it writes a dossier that states what was not checked. That last part gives Sofia the record of gaps she wants.

One limit applies to everything it reports. In the words of the marketplace README, "All results are computational predictions." They are not laboratory measurements.

The plugin ID is `binder-gauntlet@life-sciences`:

```bash
/plugin marketplace add anthropics/life-sciences
/plugin install binder-gauntlet@life-sciences
```